**Q: I'd guess the `:admin` versions of Zoom's classic calendar scopes list extra APIs that the plain versions don't. Is that so?**

It is not. The Calendar category of Zoom's classic OAuth scopes has four scopes, and each `:admin` scope lists the same set of associated APIs as its non-admin counterpart. The classic scopes reference in the Zoom plugin from Anthropic's knowledge-work-plugins repository also gives each pair an identical description:

- `calendar:read` and `calendar:read:admin`: "View calendar"
- `calendar:write` and `calendar:write:admin`: "Manage calendar"

Within each pair the APIs appear in a different order, but the entries match.